Product labels for a candle maker have long come from a TypeScript script that sends Claude a prompt through the older text-generation endpoint. The owner wants to upgrade the SDK and try a newer model.

That endpoint is the legacy Text Completions API, and newer models and features don't support it. With the move to Claude API version `2026-10-21`, it is removed from the TypeScript, Go, Java and Ruby SDKs and from the `ant` CLI. For this script, that means `@anthropic-ai/sdk` 1.0.0 doesn't include it.

The Messages API replaces it. A request carries a `messages` list whose entries have a `role` and `content`. Over plain HTTP it looks like this:

```bash
curl https://api.anthropic.com/v1/messages \
  -H "x-api-key: $ANTHROPIC_API_KEY" \
  -H "anthropic-version: 2026-10-21" \
  -H "content-type: application/json" \
  -d '{
    "model": "claude-opus-5-6",
    "max_tokens": 1024,
    "messages": [{"role": "user", "content": "Write a label for a cedar candle"}]
  }'
```